**To me, a line like "I've been following your company for a while" sounds fake in a reply that arrives instantly. Does Anthropic's lead-response skill see it the same way?**

It does. The speed-to-lead skill in Anthropic's Small Business plugin tells Claude not to invent familiarity and to refer only to what the prospect wrote in the inquiry. Its gotchas file uses this as the bad example: "I've been following Ridgeline for a while and love what you're building." Praise offered when nobody actually looked gives a reply away just as a template does. An instant reply makes it worse, because the timing shows plainly that nobody could have looked. The file adds that the speed is the impressive part and needs no decoration.